**What exactly is Rampify in the Claude marketplace? I saw it next to some SEO tools.**

Rampify is a plugin listed in the Claude marketplace for SEO (search engine optimization) and AI search visibility. Its listing describes four main offerings: site audits, keyword research, insights from Google Search Console, and fix-ready specs for your codebase. It brings a content marketing workflow into Claude and covers two kinds of search: Google search and AI search. Rampify says it is aimed especially at sites built in code rather than sites managed by a CMS (content management system).